How strictly to treat copy that names or implies a competitor is decided by a configured policy. A setting of "allowed with substantiation" means looking for the supporting evidence, while a setting of "never" means flagging every comparative claim. The policy lives in this file:

```
~/.claude/plugins/config/claude-for-legal/product-legal/CLAUDE.md
```

The instruction for Claude to follow it comes from marketing-claims-review, a skill in the product-legal plugin that Anthropic publishes in its claude-for-legal GitHub repository.